Once a Java request to Claude goes through the beta path, `client.beta().messages()`, its supporting types come from the beta side of the SDK. The response is a `BetaMessage`, stop reasons are `BetaStopReason`, context management is configured with `BetaContextManagementConfig`, and MCP setups draw on `BetaMcpToolset` and `BetaRequestMcpServerUrlDefinition`. Tool classes are named `BetaTool*`, and the request uses the beta `MessageCreateParams`. The Claude API Java SDK collects them in `com.anthropic.models.beta.messages`.

```java
import com.anthropic.models.beta.messages.BetaContextManagementConfig;
import com.anthropic.models.beta.messages.BetaMcpToolset;
import com.anthropic.models.beta.messages.BetaRequestMcpServerUrlDefinition;
```